Requests to `/v1/messages` in which Claude sets its own reasoning depth are eligible for both zero data retention and HIPAA readiness on Claude Platform. The first status has a condition, since restrictions apply to Covered Models, while the HIPAA status is listed simply as eligible. These statuses belong to adaptive thinking, a feature that is available on select models and not on every Claude model.